# Worked example: two customers, one workspace move

A scheduling product uses Linked billing, the beta Claude API feature that bills Claude usage to each customer's own Claude organization. Requests with a customer's own access token run in the OAuth app's default workspace, and the team wants to switch that from `ws-old` to `ws-new` (both names are illustrative). The back end holds a refresh token for Customer A. For Customer B it holds only an access token.

## The move done in order

The team first confirms that the operator service account, the account that bills for the app, is a member of `ws-new`. On the app's **Client authentication** tab, an admin clicks **Change workspace**, selects `ws-new`, and clicks **Save**. Nobody refreshes anything for a few minutes, since a refresh before the change reaches `auth.claude.com` can return tokens that still run in `ws-old`.

After the wait, the back end refreshes A's OAuth tokens. B approves again with the same scope, using the existing user profile and without being unlinked. Only then may `ws-old` be archived, and only if the team no longer needs it. Archiving revokes its customers' OAuth tokens.

## The same move with an early archive

Suppose someone archives `ws-old` before choosing `ws-new`. The team must stop refreshing that workspace's customers at once.

- **Customer A:** Refreshes get `invalid_grant` while no new default workspace exists. Once one is chosen, a refresh would end A's connection. The remedy is to link A again after `ws-new` is set.
- **Customer B:** The access token stops working within a few minutes, but B remains linked throughout. After `ws-new` is chosen, B approves again and needs nothing more.